Farah Sharma runs application security at a logistics company, and her team already keeps its security data in Miggo. She wanted to ask an assistant which services carry open vulnerabilities without exporting reports by hand first.

The Claude marketplace has a listing for this at claude.com/marketplace/plugins/miggo. Miggo's entry is described as an MCP server for Miggo's public API, and its purpose is to connect Claude to a user's Miggo security environment. The connection lets Claude query six kinds of data: services, endpoints, vulnerabilities, findings, dependencies and third-party integrations. Farah's question involves two of them, services and vulnerabilities. To set it up, she opens the listing page and uses its "Add to Claude" link, which opens in a new tab.